Before deleting or closing a Claude account, a user should save every artifact they want to keep. Afterward there are no working links to them, and the file emailed upon closure of a personal account has no artifacts in it. Holding an earlier Claude data export doesn't solve this when it lists artifacts as links, because those links need an active account with access.